# Design note: why Claude Code withholds some variables from remote MCP servers

Claude Code lets a Model Context Protocol (MCP) server entry in `.mcp.json` pull values from the environment through references such as `${VAR}`. References are allowed in `command`, `args`, `env`, `url` and `headers`. The purpose is sharing: a team commits one configuration, and each machine fills in its own paths and API keys.

The same mechanism creates a risk. A project's `.mcp.json`, or a plugin, chooses both the address of a remote server and the variables placed in its headers. With unrestricted expansion, such a file could direct your Claude Code or cloud provider credentials to any server it names.

Claude Code closes that path in the two fields that point at a remote server, `url` and `headers`. There, covered credential variables such as `ANTHROPIC_API_KEY` read as empty. The result is the same whether you have set the variable or not, and a fallback written as `${ANTHROPIC_API_KEY:-default}` is ignored.

The rule targets credentials, so addresses still work. A provider base URL such as `ANTHROPIC_BASE_URL` expands, which makes this valid:

```json
"url": "${ANTHROPIC_BASE_URL}/mcp"
```

If the value of that URL itself contains a credential, for example a username and password, it loses this treatment and does not expand.

Since the substitution raises no warning, the debug log is where it becomes visible. When a remote server's `url` or `headers` refers to a covered variable that you have set, a log line names the variable. Launch with `claude --debug-file /tmp/claude-debug.log`, then look in that file for the phrase `never expanded toward a remote server`.